**Which user turns are safe for the cache with thinking on**

Developers running an agent loop with thinking and prompt caching on the Claude API often want to know whether each follow-up turn will break the cache. The answer depends on what the user turn holds. Adding text or other non-tool content preserves the cache on some models and invalidates it on others. One kind of turn keeps the cache valid without that model distinction: a user message made up solely of tool results, sent as `tool_result` blocks.